`budget_tokens` is the field of the Claude API `thinking` parameter that sets a fixed thinking budget under extended thinking. When you roll back to it from adaptive thinking (effort-controlled thinking, type `"adaptive"`) on Claude Opus 4.6 or Claude Sonnet 4.6, timing matters: restore the budget between turns. Let the current turn finish under adaptive thinking, then send the next one with the Python SDK argument below.

```python
thinking={"type": "enabled", "budget_tokens": 10000}
```

Extended thinking is deprecated on both models, but requests using it work.